Four consumption styles are available to a Go program that lets the Claude API SDK's tool runner (in beta) manage a tool use loop. To wait for Claude's final response in one shot, call `RunToCompletion()`. To handle every message in the conversation through an iterator, use `All()`. To move forward one step at a time, call `NextMessage()`. To stream, create the runner with `NewToolRunnerStreaming()` and consume it through `AllStreaming()`.

```go
message, err := runner.RunToCompletion(context.Background())
if err != nil {
    log.Fatal(err)
}
```